**`forceLoginOrgUUID` compared with `forceLoginMethod: "console"`**

`forceLoginOrgUUID`, set in any settings file, makes Claude Code drop the keyless Claude Console option (sign-in without an API key) from the login screen in the sessions that file applies to. `forceLoginMethod` set to `"console"` does not achieve this alone, because a developer can retry a failed sign-in and choose the keyless option then. One route stays open even with `forceLoginOrgUUID` deployed: developers can still use an Anthropic profile, whether one they already have or one they create with `ant auth login`.